A consultancy has just handed Lucas an inherited repository. Every morning he pastes the same notes into Claude Code about how to build the project and run its tests, and he keeps putting off writing a proper briefing because he doesn't know the codebase well enough yet.

The `/init` command in Claude Code generates a starting `CLAUDE.md`, the markdown file that Claude reads automatically at the start of every session in that directory. In the project, Lucas types:

```text
/init
```

Claude explores the codebase and drafts the file, covering build commands, test commands, a structure overview and any conventions it detects. The result is a draft, so Lucas reviews it, removes anything inaccurate and commits it to git so the whole team benefits. The process takes about five minutes.